**Comparison: deleting and archiving in Linear's GraphQL API**

Linear's GraphQL API has two families of removal mutations, and neither destroys a record at once. The reference in the `linear-api` skill of Anthropic's claude-tag-plugins repository calls this soft deletion.

| | `*Delete` mutations | `*Archive` mutations |
|---|---|---|
| Effect | Record goes to the trash | Record is archived |
| Recovery window | 30 days | Indefinite |

Archived records become visible in a connection, meaning a paginated list field, when the query sets `includeArchived: true`.

Notifications, favorites and webhooks each have a removal mutation from one of these families.

**Notifications** use the archive form: `notificationArchive(id)`. Two other mutations change a notification's state. `notificationUpdate(id, input: {readAt, snoozedUntilAt})` marks a single notification read or snoozes it, and `notificationMarkReadAll(input)` marks all of them read.

**Favorites**, the issues, projects and other items a user has starred, use the delete form: `favoriteDelete(id)` unstars an item. Its opposite is `favoriteCreate(input: {issueId | projectId | cycleId | labelId | documentId})`, and `favorites(first)` shows what is currently starred.

**Webhooks** also use the delete form: `webhookDelete(id)`. An existing webhook can be changed with `webhookUpdate(id, input)`, listed with `webhooks(first)` or fetched with `webhook(id)`. New ones come from `webhookCreate(input: {url, teamId, allPublicTeams, resourceTypes, secret, enabled, label})`.